Content blocks are the pieces that make up a message returned by the Claude API. The quickstart programs loop over them and print only those that are text blocks. With `block` as the loop variable, the test depends on the Anthropic SDK in use:

| SDK | Check |
|---|---|
| Python | `block.type == "text"` |
| TypeScript | `block.type === "text"` |
| C# | `block.TryPickText(out var textBlock)` |
| Go | `block.AsAny().(anthropic.TextBlock)` |

Python and TypeScript then print `block.text`, while C# and Go print `textBlock.Text`.